Alerts that rank findings by severity need a severity value in every finding the agent reports. In the Claude Cookbook's scheduled repository reviewer (Claude Agent SDK, Python), that value is obtained by declaring a new field in the reply schema passed as `output_format`, after which replies are validated against the extended schema. The schemas and their reader code exist twice, once in the notebook and once in `scheduled_review.py`, the script that cron runs. Customizing one of them without the other leaves the two out of step, so update both together.